`/wrap-up` is the companion skill in Anthropic's launch-your-agent repository, stored at `.claude/skills/wrap-up/`. It acts as an explicit close-out or status check for an agent that has been built on Claude Managed Agents. The user can run it in Claude Code when the build is done or at any later time. It refreshes the overview page, recaps every primitive the user now owns, and suggests the next 1–2 upgrades.